**SEP-3392 rules that apply at every extension stage**

SEP-3392 (Extension Lifecycle, created 2026-09-25) sets obligations that hold for a Model Context Protocol (MCP) extension at every stage. The extension MUST stay associated with a Working Group or Interest Group. The licensing, contributor license grant, trademark and antitrust terms of SEP-2133, the earlier extensions proposal, apply to it. It MUST also be listed with its current stage on the extensions page of the MCP website, and a Beta extension's listing includes its intended destination, which is Stable or Core.